An Anthropic Workspace's `external_key_id`, the ID of its customer-managed encryption key (CMEK) configuration, is write-once. After a key is attached to a Workspace, it cannot be detached or replaced. Rotation is still possible: the underlying key is rotated on the cloud KMS, and the `external_key_id` stays the same. The Anthropic Terraform provider documents this behavior for its `anthropic_beta_workspace` data source.